Every Friday, a program lead at a logistics firm marks her project as healthy out of habit, and this week she wonders whether it has earned that label. The stakeholder-update skill in Anthropic's product-management plugin uses a Green/Yellow/Red status framework, in which a color sums up a project's condition. Green means On Track and describes work that is progressing as planned, has no significant risks or blockers, and is on track to meet commitments and deadlines. The skill adds a warning: use Green when things are genuinely going well, not as a default. The program lead can check her project against those three points before choosing a color. If the work follows the plan, nothing significant is blocking it and the deadlines will hold, Green is accurate.